**Q: Checking my understanding of the Zoom plugin's Diagnostic Page Pattern: permission comes before everything else, and audio is tested before video. Correct?**

Correct on both points. The Diagnostic Page Pattern is a JavaScript example in the probe-sdk skill of the Zoom plugin, found in Anthropic's knowledge-work-plugins repository. It uses the Zoom Probe SDK and defines an async function, `runDeviceChecks(videoCanvas)`, whose steps run in this order:

1. Request media permission.
2. Enumerate the devices.
3. Pick the camera, microphone and speaker IDs.
4. Diagnose audio.
5. Diagnose video.
6. Return the results.

The final step hands back the device list together with both diagnostic results:

```javascript
return { ok: true, devices: devices.devices, audioResult, videoResult };
```

Here `devices` is the result of the enumeration step, and `audioResult` and `videoResult` hold what the audio and video diagnostics returned.